TikTok Ads Skills by PaidSync.ai, a plugin in the Claude marketplace, has two ways of getting at an advertiser's data. It can work from exports taken out of TikTok Ads Manager, or it can work live through the PaidSync connector that comes bundled with it. According to the plugin's listing, the skills ask for the user's approval before any change is made.